# Life of a custom tool call in a Managed Agents workflow session: three outcomes

When an agent in Claude Managed Agents (beta) wants a custom tool, meaning one that the developer's client runs, the stream delivers an `agent.custom_tool_use` event. For a client that follows dynamic workflow runs, three outcomes are worth knowing.

**Answered.** The event's `evaluated_permission` is `"allow"`, the client runs the tool, and it sends this event, shown in Python:

```python
{
    "type": "user.custom_tool_result",
    "custom_tool_use_id": event.id,
    "content": [{"type": "text", "text": result}],
}
```

The link back to the call is `custom_tool_use_id`, copied from the `id` of the `agent.custom_tool_use` event. `result` is the tool's output as text.

**Answered too late.** The call came from a thread, the separate event stream in which one agent works. If the server archives that thread before the answer arrives, it can refuse the result with a 400. The client survives this. It records a line such as `f"Answer to {event.name} refused: {error.message}"` and reads the next event.

**Parked.** The call is paused for confirmation, with `evaluated_permission` set to `ask`, under `always_ask` or under `auto` with no determination. Each language filters it out in its own style:

```python
case "agent.custom_tool_use" if event.evaluated_permission == "allow":
```

```typescript
if (event.evaluated_permission !== "allow") break;
```

Python's guard prevents the case from matching, and TypeScript enters the case and leaves at once. In both, the call stays paused indefinitely unless another branch answers it. That branch should deny calls when the client is unattended. It must never allow every call, because `always_ask` would then behave as always allow.

The last two outcomes look different in the client's output. A late answer leaves a "refused" line, while a parked call leaves none, because the branch never reached its `send`.